A field sales manager named Tomas works at his desk on Mondays and spends the rest of the week visiting customers with only a phone and a borrowed browser. He would like to reach the same Claude workspace sessions wherever he is.

The workspace he uses is Cowork, which connects Claude to his tools through connectors and reads browser tabs through Claude in Chrome. Cowork lives in the Claude Desktop app, so that is its home on his office computer. To reach it on the road, he needs remote sessions, which run on Anthropic's servers. With remote sessions, his Cowork sessions are available on web and mobile as well.

Availability of remote sessions depends on the plan, so Tomas should check what his plan includes before counting on phone or browser access.